**List Sessions (Amazon Bedrock): the full curl command**

List Sessions, the beta Claude Managed Agents endpoint on Amazon Bedrock, returns a list of sessions in response to this complete curl call:

```bash
curl https://bedrock.$AWS_REGION.amazonaws.com/anthropic/v1/sessions \
    -H 'anthropic-version: 2026-10-21' \
    -H 'anthropic-beta: managed-agents-2026-04-01' \
    --aws-sigv4 "aws:amz:$AWS_REGION:bedrock" \
    --user "$AWS_ACCESS_KEY_ID:$AWS_SECRET_ACCESS_KEY" \
    -H "x-amz-security-token: $AWS_SESSION_TOKEN"
```

No query parameters are set, so the defaults apply: archived sessions are excluded, results come newest first by `created_at`, and a page holds at most 100 sessions. The command reads four shell variables for the region and AWS credentials.